Once a backend is connected, the core signaling/media socket model of Zoom Realtime Media Streams (RTMS) is shared across products. Meetings, webinars, and Video SDK sessions use start/stop webhooks, while one product adds a separate event family, has product-specific stream/session identifiers, and uses a Contact Center or approved RTMS integration as its app type. The partner-built Zoom plugin's `zoom-rtms` skill advises handling it with the same transport model. That product is Zoom Contact Center Voice, with its RTMS/ZCC Voice events.